`corpus_register` and `corpus_prepare` are the only two tools of the Claude for Healthcare contracts skill's documents server that take a directory, and paths enter through them into a single module, `servers/documents/src/ingest.mjs`. Both canonicalize the root, resolving symlinks, and require a real directory. The scan beneath that root never follows symlinks, and anything that isn't a regular file reached through regular directories is reported as excluded. A link in a received folder therefore can't pull another corpus or a credentials file into the database. Every other tool takes names and ids.